The device management console at a regional bank shows "installed" on all forty pilot laptops, and Priya, the help desk lead, is about to close the ticket. An install status tells her that the package landed, but it does not show whether an employee can actually start handing work to Claude.

After the Claude Desktop app is deployed for Claude Cowork, Claude's product for delegated multi-step tasks, an administrator should verify three things:

1. The VM (virtual machine) image downloads.
2. The app launches.
3. The user authenticates via SSO.

These checks follow deployment whether the installer was pushed through an MDM tool or users installed it themselves. Priya sits down with a pilot user, confirms that the VM image has downloaded, watches the Claude Desktop app open, and has the user sign in through the bank's single sign-on before she marks the deployment done.